Metadata discovery is the first step in how the Claude Messages API loads Agent Skills, which are folders of instructions, scripts and resources. For each Skill listed in the request's `container` parameter, Claude receives two pieces of metadata in the system prompt: the Skill's name and its description. The full instructions of a Skill are a separate matter, and Claude loads them only when they are needed.